**How many Claude models on Amazon Bedrock keep thinking valid after compaction? Is a Fable model among them?**

Four, and one is a Fable model. On Amazon Bedrock, compaction and preserved thinking is in beta through the Messages API for Claude Fable 5.1, Claude Opus 5.5, Claude Sonnet 5.5 and Claude Haiku 5.5 only. Claude Fable 5.2 is not on the Bedrock list, and neither are Claude Opus 5.6, Claude Sonnet 5.6 or the Claude Mythos models. With a supported model, the API summarizes older messages and the thinking blocks in the turns that follow the summary can stay valid. Include the beta header `compact-2026-09-04` on those requests.